A network administrator inherits a colleague's notes on turning on IPv6 for the virtual machine that the Claude app uses as its workspace. The notes give one setting name, a newer profile gives another, and he wonders whether these are two different settings.

They are the same managed-configuration key in Claude Desktop on 3P (third-party), renamed between versions. The current name is `workspaceVmIpv6Enabled`. Before version 19.28495.0, the key was called `coworkVmIpv6Enabled`. He should therefore check which version his machines run and use the name that belongs to it.

In the app, the setting appears as "Enable IPv6 in the workspace VM", in the Connection category. It also works with the Admin Console, and unless a label in its entry says otherwise, it can come from an MDM (mobile device management) profile, the local configuration file or a bootstrap server.